Carlos is viewing the Finance organization in the Claude for Government organization admin portal when a message arrives saying that the Inspections organization is blocked. As tenant administrator he wants to fix Inspections, and he is wary of changing Finance by accident.

He opens **Settings > Readiness** in the tenant admin portal. Because his tenant has more than one active organization, a card lists each as **Ready** or with the step that blocks it. Expanding the Inspections row loads that organization's full checklist inline, with the same steps that the organization Readiness page has.

Any button he clicks in the expanded row acts on that row's organization, Inspections. It does not act on the organization he is currently viewing in the organization admin portal, so Finance is left alone.